# Briefing: OAuth Material in the Partner-Built Zoom Plugin

**What the plugin is.** Anthropic's `knowledge-work-plugins` GitHub repository includes a Zoom plugin for Claude under `partner-built/zoom-plugin`. By its README's account, the plugin helps choose the right Zoom surface, shape implementations, debug failures, and route into the right Zoom references without making the user read the whole doc tree first. It is installed as a local Claude plugin, with its manifest at `.claude-plugin/plugin.json`.

**Where OAuth tokens come in.** The bundled Zoom MCP connectors are defined in `.mcp.json`. Before using those MCP servers, a user exports bearer tokens for the Zoom surfaces that Claude should use. Two of the three placeholder values name a Zoom user OAuth access token:

```bash
export ZOOM_MCP_ACCESS_TOKEN="your_zoom_user_oauth_access_token"
export ZOOM_DOCS_MCP_ACCESS_TOKEN="your_zoom_docs_mcp_access_token"
export ZOOM_WHITEBOARD_MCP_ACCESS_TOKEN="your_zoom_user_oauth_access_token"
```

**What the redirect URI page says.** The plugin has an OAuth skill with a `troubleshooting` folder, and one file there, `redirect-uri-issues.md`, is titled "Redirect Uri Issues". Its content is brief. It states "Common OAuth error codes: 4700-4741" and lists no individual codes or fixes.

**Where the detail lives.** Anyone who needs to know about one particular Zoom OAuth error is directed from that page to the skill's `oauth-errors.md` file, linked as `../references/oauth-errors.md`. The troubleshooting page calls that file the complete error reference and tells readers to consult it for specific error details.

**Related workflow.** Among the plugin's slash workflows, `/setup-zoom-oauth` covers the choice of auth model, scopes, and redirect flow for a Zoom app.